When one stage of a data-migration agent finishes, its code writes a status note and moves on. The developer wonders whether a self-written note will cause trouble on Claude Fable 5.1, which has preserved thinking and checks resent thinking blocks against the conversation that produced them.

It depends on what travels with the note. Thinking in turns kept after a summary your code wrote fails that check. If the next Claude API request carries only the summary and the next instruction, combined in one user message, no earlier thinking is sent at all:

```python
history = [
    {
        "role": "user",
        "content": f"Status so far:\n{my_summary}\n\nNext: migrate the orders table.",
    }
]
```

Nothing old needs stripping or dropping, and the thinking Claude produces from this point onward is valid when it is sent back.